**Q: My Claude Code timeout error has extra text after "Request timed out". It says "No data arrived" and mentions some variable. What is it telling me?**

The extra text is the fix. When the message continues past `Request timed out` and names an environment variable, do what the message says.

`No data arrived` identifies which timer fired: the body idle timeout ended the request. That limit is separate from the request timeout that `API_TIMEOUT_MS` controls. For a non-streaming attempt, where the body idle timeout runs, it defaults to 5 to 6 minutes without a response, however high `API_TIMEOUT_MS` is set. Follow the instruction for the variable your message names.